**Duplicate rows when joining Claude Code prompt events**

If a query joins Claude Code's OpenTelemetry `user_prompt` events to other events on `prompt.id` and a turn's rows appear more than once, check for prompts picked up from the queue during that turn. Such prompts are logged with the running turn's `prompt.id`, so each one adds another copy of the turn's rows. The fix is to leave them out and join only the `claude_code.user_prompt` events lacking `delivery.mode`. Queued prompts are the ones where `delivery.mode` equals `mid_turn`, an attribute present from Claude Code v2.1.324.